**`Ctrl+E` and `Ctrl+S` in the Claude Code session picker**

In Claude Code's session picker, which `/resume` or `claude --resume` opens, `Ctrl+E` archives the highlighted session or unarchives it. Archiving hides a session from the picker. `Ctrl+S` shows or hides the archived sessions. Each shortcut is conditional on the picker's keyboard hints: `Ctrl+E` applies if the hints show `ctrl+e`, and `Ctrl+S` applies if they show `ctrl+s`.